Narrowing a Workload Identity Federation rule for Idira Secure Workload Access (SWA) includes limiting the lifetime of the Anthropic access tokens that the workload obtains for the Claude API. This limit is configured on the federation rule and expressed in seconds, with `600` as one example value. The field to set is `token_lifetime_seconds`, which is separate from the SWA trust domain's `jwt.token_ttl` that governs the JWT-SVID identity token.